Porting a member-listing command from the `ant` CLI to the SDK can change how many results come back from the Admin API. In the CLI, the number given for a Claude Enterprise member or invite list caps the total, although for group and role lists it controls page size. The SDK keeps requesting further pages as code iterates, so its number controls page size and not the total. The CLI option is `--limit`, and the SDK parameter is `limit`.